# FAQ: two environment variables for MCP in Claude Code

**How do I start Claude Code once without my claude.ai connectors?**

Set `ENABLE_CLAUDEAI_MCP_SERVERS` to `false`. Connectors are the MCP servers added in claude.ai, and the variable switches off the ones that Claude Code fetches itself, for the current shell session only.

```bash
ENABLE_CLAUDEAI_MCP_SERVERS=false claude
```

**Is there a settings-file equivalent?**

Yes. `"disableClaudeAiConnectors": true` has the same effect and is accepted in any settings scope. It does not remove connectors in cloud sessions, where the cloud host delivers them. The desktop app's local and SSH sessions honor it only from managed settings, on Claude Desktop v6.6395.0 or later.

**How do I let MCP tools return more output?**

Export `MAX_MCP_OUTPUT_TOKENS` before starting Claude Code. Without it, the maximum is 25,000 tokens.

```bash
export MAX_MCP_OUTPUT_TOKENS=50000
claude
```

**I raised that value. Why does the transcript viewer still warn me?**

The warning has its own threshold. It appears whenever an MCP tool's output is larger than 10,000 tokens, and that figure is fixed.

**Why was a 60,000-character result still saved to a file?**

A separate character rule applies to calls that finish in the foreground. When a tool doesn't declare `anthropic/maxResultSizeChars`, the annotation through which a server sets a tool's own limit, Claude Code saves a successful result without image content to a file as soon as it is longer than 50,000 characters. The token count plays no part, and `MAX_MCP_OUTPUT_TOKENS` cannot move the threshold. Calls that Claude Code moved to a background task deliver their results through the task notification.